`temperature`, `top_p`, and `top_k` are sampling parameters in Claude API requests. On Claude Sonnet 5 (`claude-sonnet-5`), setting any of them to a non-default value returns a 400 error. This is one of the behavior changes that apply when migrating to the model, so code that tunes sampling needs those custom values removed before it targets Claude Sonnet 5.